**Q: We run a fairly heavy production workload on the bigger Claude models and the bill keeps growing. Would fine-tuning Claude 3 Haiku help with cost or latency?**

According to Anthropic, it can help with both, under one condition. The July 10, 2024 announcement of Claude 3 Haiku fine-tuning in Amazon Bedrock listed faster speeds at lower cost as a benefit. Costs go down and results come back faster in production deployments where Claude 3 Haiku can be used in place of Sonnet or Opus. The saving therefore depends on whether the fine-tuned Claude 3 Haiku can take over the work that Sonnet or Opus is doing for you.